**I'm new to diligence work. The handoff summary in the corporate-legal plugin shows three numbers next to "Change of control." How do I read them?**

The Results table in the ai-tool-handoff skill, from Anthropic's claude-for-legal repository, gives each clause type, such as change of control or assignment, three counts. "Docs flagged" counts the documents that Luminance or Kira flagged. "After judgment layer" counts what remains once judgment is applied to the flagged clauses, and "Material" counts the ones that are material. For change of control, the second figure is the clauses actually triggered by the deal structure, and the third is those above the materiality threshold.

```markdown
| Clause type | Docs flagged | After judgment layer | Material |
|---|---|---|---|
| Change of control | [N] | [N actually triggered by deal structure] | [N above threshold] |
| Assignment | [N] | [N] | [N] |
```